A founder with a small engineering team is about to commit to a design for a product whose core is a language model. Before she does, she wants to hear how companies already building this kind of product decided to structure their systems, and she would rather hear it from the teams themselves.

One place to find that is the Code with Claude San Francisco session titled "Building AI-native: Inside the stacks powering Cognition, Gamma, and Harvey." In it, three teams building AI-native products, Cognition, Gamma and Harvey, discussed the architectural decisions behind their stacks, meaning the set of technologies each product is built on. It suits her question because it puts three companies' choices in one conversation.

A recording is available on claude.com. She can open the session page and choose "Watch recording":

https://claude.com/code-with-claude/session/sf-building-ai-native-inside-the-stacks-powering-cognition-gamma-and-harvey